**The Agent Implementation Workflow in Anthropic's Zero Trust Guide**

Anthropic's "Zero Trust for AI Agents" guide holds that successful agent implementation requires a defined, repeatable process built on the guide's security architecture. The process runs in phases, each addressing specific security controls while mitigating the threats the guide identifies. The first four are to identify requirements, manage supply chain risks, define agent boundaries, and defend against prompt injection.

Phase 1 comes before any building. A team sets out the regulatory requirements it must meet, the operational goals it is pursuing and the constraints it works within, and it gets security, legal, compliance and business stakeholders aligned.

Phase 2 concerns components that can be tampered with between source and consumer. One of its tools is the AI Bill of Material (AI-BOM), which extends software composition analysis to AI components by tracking model provenance, training dataset lineage and fine-tuning parameters. OWASP's AI-BOM extends its CycloneDX ML-BOM and is offered as a web tool. The guide advises folding an AI-BOM into existing supply chain security processes, so that model components receive the rigor already applied to code dependencies.

Phase 3 fixes what each agent may do, when it should escalate to a human for approval, and the resulting blast radius, meaning what could go wrong if the agent were compromised.

Phase 4 compares the task to input sanitization on traditional technologies such as databases: information presented to an agent must be controlled and cleaned. Defenses have to cover direct attacks arriving through user input and indirect attacks arriving through external data sources. According to the guide, input isolation, constitutional classifiers and limiting attack surfaces, added to escalation triggers and scope limitations, greatly reduce the risks of prompt injection.